# Design note: `--profile` versus `ANTHROPIC_PROFILE` in the ant CLI

The `ant` CLI stores each Claude API sign-in under a named profile, and the active profile serves any command that names none. A single API command can use a non-active profile through a flag or through an environment variable, and later commands stay on the active profile:

```bash
ant --profile other-ws models list
ANTHROPIC_PROFILE=other-ws ant models list
```

The two forms diverge once other credentials are in the environment. The rules below for `--profile` and for failing requests describe the latest version of `ant` and apply unless a key or token is piped to the command.

**Credentials.** `ANTHROPIC_PROFILE` loses to `ANTHROPIC_API_KEY` and to `ANTHROPIC_AUTH_TOKEN`, as the active profile does. Requests go out with the environment credential, and `ant` says so in a note on stderr. The `--profile` flag reverses the outcome: both variables are ignored, and `Authorization` or `X-Api-Key` lines in `ANTHROPIC_CUSTOM_HEADERS` are removed from the request.

**Destination.** With `--profile`, `ANTHROPIC_BASE_URL` is skipped. An explicit `--base-url` comes first, the profile's own `base_url` second, and `https://api.anthropic.com` is the fallback.

**Missing or signed-out profiles.**

| Situation | Result |
|---|---|
| `--profile` names a nonexistent profile | Requests fail |
| `--profile` names a signed-out profile with no federation settings | Requests fail |
| `ANTHROPIC_PROFILE` names a nonexistent profile, neither credential variable set | Requests fail |
| `ANTHROPIC_PROFILE` names a nonexistent profile, `ANTHROPIC_API_KEY` or `ANTHROPIC_AUTH_TOKEN` set | The missing profile doesn't fail the request |

In a shell that exports a key or token, pass `--profile` when the request has to use the profile's credentials.